# Design note: partial and fallback tool results in the TypeScript Agent SDK

Several tools in the TypeScript Agent SDK return less than everything, or return data in an alternative field. A results view should detect each case.

**Artifact listings.** The list action of the `Artifact` tool returns `artifacts` rows, each with `title`, `url` and optional `updatedAt` and `lastViewedAt`. The array's length is not the full count when `truncated` is set, because that flag means more artifacts exist than the requested limit. For a count, use `total`, which includes matches in the listed scope beyond `limit`. Show "at least" whenever `total_at_least` is set, since the number is then only a floor. Both count fields require Agent SDK v0.3.292 or later.

**MCP directories.** `ReadMcpResourceDirTool` lists one level: the direct children in `resources`, with `"inode/directory"` as the mimeType of subdirectories and `error` describing a server's failure to list. A large listing may drop children, and `leftOut` counts them on Claude Code v2.1.339 or later.

**Project reads.** A missing `content` in a `project_read` result from the `Projects` tool does not mean an empty document. Only small text docs come inline, and larger ones go to the `local_file` path.

**Project searches.** `project_search` returns RAG `hits` and `rag: true` only when the project's index is available. Each hit's `name`, `doc_uuid` and `text` are optional. Without the index, the result is a `docs` array of paths.

```typescript
function countLabel(total?: number, total_at_least?: true) {
  if (total === undefined) return "count unavailable";
  return total_at_least ? `at least ${total}` : String(total);
}
```